Gabriel, a cloud engineer, wants model traffic to Amazon Bedrock to use a custom URL, so he exports an environment variable on the server his developers sign in to from Claude Code. Requests keep going to the usual address, and the log warns:

```text
ANTHROPIC_BEDROCK_BASE_URL is set in the gateway's environment, but the gateway does not read it
```

Claude apps gateway ignores this variable and logs the same warning for `ANTHROPIC_VERTEX_BASE_URL` and `ANTHROPIC_FOUNDRY_BASE_URL`. An upstream, meaning a configured destination for model requests, goes to its provider's default endpoint when it has no `base_url`.

Because Gabriel does want his URL used, he copies it into the `base_url` key of each upstream that the warning names. An operator who is content with the default endpoint removes the variable instead.